For the `auto` permission policy in Claude Managed Agents (beta), intent comes from what you post in `user.message` events, and it can move the server to allow a call that it would otherwise deny. Some calls remain high-risk no matter who asks. Four other inputs do not count as intent: tool results, fetched webpages, MCP server responses, and messages between session threads. The server can still read them as part of the session, so their content can influence a later decision.